**Who may set forwarded session metadata keys**

Other services might rely on session metadata that a self-hosted Claude Managed Agents server forwards to them through request headers or agent tokens. Control over those values is therefore tied to the caller's role. Most people should hold `user`, under which an attempt to set a forwarded key fails with a `403` error. The freedom to put any value in those keys belongs with people trusted to choose it, through the `developer` role.